An online furniture store has a TypeScript backend whose shopping assistant calls Claude and runs stock-lookup tools through the SDK's tool runner. The developer can't tell which step of a slow reply took the time.

OpenTelemetry tracing in the Anthropic TypeScript SDK addresses this, since the SDK can emit a span (a record of one operation) for every request and every tool use that the tool runner runs. Begin by getting the newest SDK release:

```bash
npm install @anthropic-ai/sdk@latest
```

The store has no OpenTelemetry SDK in place yet, so four more packages are needed. They bring the OpenTelemetry SDK with a console exporter for printing spans:

```bash
npm install @opentelemetry/api @opentelemetry/sdk-trace @opentelemetry/context-async-hooks @opentelemetry/core
```

A backend that already uses the OpenTelemetry SDK runs only the first command. After installing, register a tracer provider, the object that creates spans, before the first call to be traced.